A legal operations specialist at a law firm is tracing why a draft was saved where it was, and who decided whether other clients' folders could be consulted. She suspects the matter-workspace skill in the corporate-legal plugin of Anthropic's claude-for-legal repository, but the skill makes neither choice.

It does not auto-route outputs. The substantive skill, meaning the one doing the legal work, decides where to write. The matter-workspace skill tells it which folder is active, not what to put in it. A matter may have an optional `outputs/` subfolder for skill outputs.

It also does not decide whether cross-matter access is appropriate. The `Cross-matter context:` flag in the practice-level CLAUDE.md governs reading across matter folders, and the skill reads that flag and obeys it. The skill describes itself as a thin file-management layer.